`Error: Input contained only whitespace` and `Blank prompt — the message was only whitespace, so nothing was sent to the model.` are two Claude Code messages with the same cause. Each appears when the input holds whitespace and no other characters. Claude Code rejects such input, and the second message states outright that the model received nothing. Supply a prompt that contains actual text.